At a solar-panel quoting startup, an engineer keeps a collection of saved HTTP requests for managing the company's Claude organization. Teammates paste in different kinds of credentials, and he wants one header template that fits all of them.

For the Claude Platform Admin API, that template is `authorization: Bearer`, because every accepted credential can travel there. The rules per credential are:

| Credential | `x-api-key` | `authorization: Bearer` |
| --- | --- | --- |
| Access token with the `org:admin` scope | no | yes |
| Console Admin API key (`sk-ant-admin...`) | yes | yes |
| Personal or service account key scoped to the organization | yes | yes |

The keys are flexible and the access token is not. A shared header doesn't make the credentials interchangeable: service-account, federation-issuer and federation-rule endpoints accept only the access token, and by default so do sensitive actions in a Claude Console organization, such as inviting a member.